DMCA §512(f) liability "runs in both directions", warns the takedown skill in Anthropic's claude-for-legal ip-legal plugin. It applies to people who send takedown notices and equally to people who send counter-notices contesting them. The warning appears in the gate shown before a §512(g)(3) counter-notice is delivered, next to the reminder that the counter-notice's perjury statement is real.